**Recipe: streaming part of a chat in TypeScript with `fetch` (Compliance API)**

This generator reads a very long claude.ai chat in pieces. It needs a Claude Enterprise organization and a Compliance Access Key with `read:compliance_user_data`, because an Admin API key receives 403 Forbidden here.

```typescript
async function* messagesSince(chatId: string, since: string) {
  let after: string | undefined;
  while (true) {
    const params = new URLSearchParams({
      limit: "100",
      order: "asc",
      "created_at.gte": since,
    });
    if (after) params.set("after_id", after);
    const res = await fetch(
      `https://api.anthropic.com/v1/compliance/apps/chats/${chatId}/messages?${params}`,
      {
        headers: {
          "x-api-key": process.env.ANTHROPIC_COMPLIANCE_ACCESS_KEY!,
          "anthropic-version": "2026-10-21",
        },
      },
    );
    if (!res.ok) throw new Error(`HTTP ${res.status}`);
    const chat = await res.json();
    for (const m of chat.chat_messages) {
      yield {
        chatName: chat.name,
        email: chat.user.email_address,
        message: m,
        files: m.files ?? [],
        generated: m.generated_files ?? [],
        artifacts: m.artifacts ?? [],
      };
    }
    if (!chat.has_more) return;
    after = chat.last_id;
  }
}
```

The loop exists only because `limit` is set. Remove `limit` and the endpoint sends the full message set in one response. Paging uses `limit`, `after_id` and `before_id` in the request, and `has_more`, `first_id` and `last_id` in the reply.

Messages come sorted by `created_at`, and `order` accepts `asc` or `desc`. The `created_at.gte` bound is one of eight: `gt`, `gte`, `lt` and `lte` work on both `created_at` and `updated_at`.

The chat name and user email come from the same reply, which carries chat metadata beside `chat_messages`. That metadata also includes `id`, `created_at`, `updated_at`, `deleted_at`, `href`, `model`, `organization_uuid`, `project_id`, `tags` and the user's `id`.

The three `?? []` guards are required, since `files`, `generated_files` and `artifacts` can each be `null`. Uploads typically appear on user messages and artifacts on assistant messages, so many messages have nothing in at least one array.